Setting a default model in Claude Enterprise does not guarantee that people use it, because members can pick other models available to them. Usage that sits far from the organization's defaults is a sign that advice on which model fits which task may not have reached users or persuaded them. To catch such a gap, admins should audit on a recurring basis the models users really select, and then review whether their model guidance is getting through.